**It's a real shell, so `vim`, `less` and windowed programs should all work with Claude's bash tool, right?**

They don't. The session behind Claude's bash tool, in which your application runs the commands that Claude requests, has two limits here. First, interactive commands are out: `vim`, `less`, password prompts and any other command that waits for input on stdin can't run. Second, the session is command-line only, so GUI applications can't run either.

A command that waits for input never completes and blocks the session. Guard against that by giving every command a deadline. When the deadline passes, stop the shell and everything the command started, restart the session, and return the message as a `tool_result` with `is_error` set to `true`.